**Logging the response body won't reveal the cause**

A developer who prints the full body of a denied federated token exchange learns only that it was a `401` `authentication_error` reading `Authentication failed`. Claude Platform's Workload Identity Federation withholds the reason from the response by design. The failed validation step, the inspected JWT claims, and the evaluated issuer and rule are visible elsewhere: on the Claude Console's authentication history page, https://platform.claude.com/keys/workload-identity?tab=history, which is the place to start.